`skills/oauth/references/classic-scopes.md` is a reference file in the Zoom plugin, which lives at `partner-built/zoom-plugin` in Anthropic's knowledge-work-plugins GitHub repository. Titled "Classic OAuth Scopes", it lists Zoom's classic OAuth scopes under category headings such as Account, Billing, Calendar, Tasks and User. Each entry gives the scope name, a short description and the APIs associated with it. At its top, the file credits Zoom's developer documentation at https://developers.zoom.us/docs/integrations/oauth-scopes/ as the origin of the list.